**Q: How can I tell that my Keycloak claim enforcer is really being applied to grants from self-hosted Claude Managed Agents? I assume I'd see `invalid_grant` when it rejects one.**

In this test the expected `answer` is `invalid_request`. The `jwt-claim-enforcer` executor, in your client profile, limits the claim `platform` to `managed_agents`. Only workload authorization grants carry that claim, so it replaces the `typ` check that Keycloak doesn't perform.

To test it, swap the executor's claim name for one that grants don't have, such as `platform_test`. Have the test agent call a tool in a new session, then look for an `answer` of `invalid_request` in the session's deployment log. Set the claim name back to `platform` and confirm that the same call works.